**My understanding is that Claude Code pastes CLAUDE.md into the system prompt at startup. Same for output styles. Correct?**

That's a mistaken picture on both counts. The system prompt is what Claude reads ahead of your conversation on each request, and neither your CLAUDE.md files nor your output style's instructions belong to it. Claude Code places them in the conversation itself, as system reminders: messages that Claude Code adds to supply context and that Claude reads alongside what you type. If you do want text in the actual system prompt, use `--append-system-prompt` to add to it or `--system-prompt` to replace it.